A university student who coordinates service projects for her residence hall has two jobs each term. First she has to find charitable organizations worth considering, and then she has to look more closely at the few that make her shortlist. She wants to know whether a single add-on for Claude covers both steps or only the first.

The Benevity plugin, offered on the Claude marketplace for finding and engaging with verified nonprofits, provides two tools whose names line up with those steps. One is Benevity Nonprofit Search, and the other is Benevity Get Nonprofit Details. Those two are the whole tool list on the plugin's page at claude.com/marketplace/plugins/benevity. That listing also states that the plugin searches Benevity's database of more than 2.3 million verified nonprofits for causes to donate to or volunteer with. She can install it with the page's "Add to Claude" link.